**`is_error` for tool execution errors**

`is_error` is a field of the `tool_result` content block in the Claude Messages API. Set it to `true` when a client tool, one that runs in your own code, throws an error during execution. The block goes in a `user` message, its `content` holds the error message, and its `tool_use_id` is the `id` of the `tool_use` block that requested the call.

```json
{
  "role": "user",
  "content": [
    {
      "type": "tool_result",
      "tool_use_id": "toolu_01A09q90qw90lq917835lq9",
      "content": "ConnectionError: the weather service API is not available (HTTP 500)",
      "is_error": true
    }
  ]
}
```